A release gate in Claude Code that parses its input with `jq` has two risks to handle: a different `jq` placed earlier on PATH, and a `jq` that is missing or returns an error. Calling `/usr/bin/jq` by absolute path handles the first. For the second, each `jq` call is followed by `|| fail`, which prints to stderr and stops the release:

```bash
jq=/usr/bin/jq
fail() {
  echo "Release gate: jq failed, so this release is blocked. Tell the platform team." >&2
  exit 2
}
input=$(cat)
version=$("$jq" -r '.tool_input.version' <<<"$input") || fail
```

This works because a `PreToolUse` hook script that ends with exit code 2 blocks the tool call.